The disk on a weather-data company's utility server filled overnight, and the daily record check ended with code `3`. For `axt-verify`, Anthropic's open-source verifier for the Access Transparency transparency log (beta), that status means the run could not complete, so the step after freeing space is to run it again. In `run`, work already verified is saved to the state file.

A state or `--save` file that could not be written is one cause. The others are network errors, rate limiting or server errors that outlasted the retries, an unexpected response, and an `events FILE` event whose index no published checkpoint covered within the wait.

Retrying has limits. Once a run has succeeded, escalate a `3` that persists. If `events FILE` reports the same event as not yet covered on two runs at least a day apart, handle it as a verification failure.